`setPermissionMode()` is the `Query` method that changes a running session's permission mode in the TypeScript Agent SDK. The general settings method `applyFlagSettings()` is no substitute for it: if you pass the `permissions.defaultMode` key to `applyFlagSettings()`, the running session keeps the permission mode it already has. Both methods are available only in streaming input mode.

```typescript
// q is the Query object; newMode is the permission mode to switch to
await q.setPermissionMode(newMode);
```